**`share-audio-change` (Zoom Video SDK for Web)**

`share-audio-change` is an event in the Zoom Video SDK for Web that fires when the state of share audio changes. Share audio is the system or tab audio sent along with a shared screen. The payload is `{ state: 'on' | 'off' }`, so the `state` field holds one of those two strings. The event is in the key events table of the screen-share guide in the partner-built Zoom plugin (anthropics/knowledge-work-plugins).

```javascript
client.on('share-audio-change', (payload) => {
  console.log('Share audio:', payload.state);
});
```